**Applying review findings to the working tree**

Having Claude Code review code and then apply the findings, including reuse, simplification and efficiency suggestions, to the working tree arrived on May 27, 2026 in version 2.1.152 as `/code-review --fix`. That release also made `/simplify` call the same command. A day later, version 2.1.154 separated them: `/simplify` ran a cleanup-only review and applied the fixes instead of running the full bug-hunting review of `/code-review --fix`.